A firmware engineer needs register definitions from a 900-page microcontroller manual, so she attaches the whole PDF to a non-interactive Claude Code run. It stops with:

```text
PDF too large (max 100 pages, 20MB). Try reading the file a different way (e.g., extract text with pdftotext).
```

An attached PDF in Claude Code is limited to 100 pages and 20MB, and her manual is far past the page count. She has two ways around it.

She can skip the attachment and ask Claude to read a page range with the Read tool, such as only the chapter on timers. Page-range reads render pages with `pdftoppm`, so they can fail if poppler-utils isn't installed.

Alternatively, she can extract the text with a tool like `pdftotext` and reference the output file by path.